Zoom Whiteboard for Claude handles whiteboards that already exist in Zoom with four tools. The plugin, listed in the Claude marketplace, uses one tool to list whiteboards, one to get a single whiteboard, one to update a whiteboard's metadata and one to delete a whiteboard. These sit alongside its separate tools for creation, collaborators and content.

```
list_whiteboards
get_a_whiteboard
update_a_whiteboard_metadata
delete_a_whiteboard
```